**Q: I'm puzzled by some zeros in my Claude app's eval results. The transcripts end in "retries exhausted" or have an empty output, yet the cases are scored and not marked as errors. How should I treat them?**

A: Treat them as infrastructure failures. Some eval harnesses score such a failure as zero instead of raising an error, so it looks like a wrong answer. In the failure categorization of the Claude API eval hill-climbing workflow (`/claude-api hillclimb`), a zero-scored case belongs in the harness/infra bucket when its transcript carries infra markers: retries exhausted, stall ceilings or empty outputs. That is the same bucket as cases that openly errored on a timeout or a rate limit. The harness needs fixing, and you must decide the handling rule for these scored-in zeros before comparing scores between variants.